**`capabilities.code_execution` is false. Does that mean no code execution tool?**

Not necessarily, because that field answers a different question. The Claude API's beta Models API (`GET /v1/models`) has two entries with the same name at different levels.

The top-level `capabilities.code_execution` says whether code that the model runs inside the code execution tool can call the other tools in the request. Programmatic tool calling relies on this, and so does dynamic filtering for web search and web fetch.

Whether the model supports the code execution tool at all is reported under `capabilities.server_tools.code_execution`. Check that nested entry if you only need the model to run code, and check the top-level entry if that code has to invoke your request's other tools.